Within the Claude marketplace plugin Bulk Edit Listings for Etsy, the bulk-edit-tags skill does three things to many Etsy listings at once: it adds tags, clears all their tags, or sets materials. These changes come with a preview and an approval step. The skill is intended for a seller who wants the same tag or material on several listings, or who wants seasonal tags.